"Remote Control is not yet enabled for your account" was the wording Claude Code used before v2.1.239 for the message that now reads "Remote Control isn't enabled for this account". The message means the Remote Control availability check for your signed-in account came back off, usually because of cached entitlements that are outdated after a plan change. Run `claude auth logout`, then `claude auth login`, and update Claude Code if you're on an old version. On versions before 2.1.154, the older wording also appears when an environment variable turns off feature-flag evaluation.